Mei Ling, a nurse, is moving out of her parents' home and can't decide whether to rent a room-sized flat or save toward buying. She already uses Claude for other things and would like to look at Singapore listings by talking through what she wants, without clicking between pages.

ANJU Singapore Property Search, a plugin in the Claude marketplace, is built for this. It lets a person search, compare and check Singapore homes on ANJU (anjuspace.com) from inside a conversation. Both homes for sale and homes for rent are covered, so Mei Ling can look at either path. The housing types are HDB flats, condos, executive condos and landed houses.

To start, she opens the plugin's listing in the Claude marketplace and selects "Add to Claude", then describes the home she has in mind.